An export job at a grocery cooperative asks for 100 records at a time and quits when a batch comes back smaller, so the file of members' saved Claude instructions is sometimes cut short. That stopping rule is wrong for the Compliance API's user preferences endpoint, `GET /v1/compliance/organizations/{org_uuid}/user_preferences` (beta, Claude Enterprise only). A page may hold fewer results than `limit`, even none, without being the last. The loop should end only when `next_page` is `null`, which is also when `has_more` is `false`. Until then, each request copies `next_page` unchanged into the `page` parameter. `limit` defaults to 20 and cannot exceed 100. Every request must also repeat the same `include_unset` and `user_ids[]` values as the first; different values return 400 Bad Request. The key needs `read:compliance_user_data`.